Enrollment closes the process of becoming a platform that offers Enterprise Frontier Safeguards (EFS) to end customers on Amazon Bedrock:

```bash
aws bedrock put-trusted-access-program-account-enrollment \
  --program-identifier anthropic-efs-platform \
  --opt-in enabled \
  --region us-east-1
```

Just before it, the company disables EFS and Enterprise Data Controls for the AWS account, a change that could also end zero data retention there. Before either step, Anthropic must have reviewed and approved the application. The company knows that has happened when the following command returns `eligible`:

```bash
aws bedrock get-trusted-access-program \
  --program-identifier anthropic-efs-platform \
  --region us-east-1
```